"14 analysis, 5 estimate, 6 judgment." A line of this kind tells a reader how many of a trade study's scores were derived from analysis, how many were estimated and how many rest on judgment. The figures are an example, and the three categories are the bases by which scores get tallied. Placing this count in the header is a requirement of the trade-study-report skill, part of the Claude for Manufacturing plugin.